Five token checks appear in the Claude Tag documentation for a custom gateway: signature, issuer, audience, expiry and subject. The first four decide whether a Claude Tag identity token verifies, with the issuer needing to match an accepted issuer exactly and the audience needing to be the registered value. In Anthropic's sample gateway, any failure among these produces a generic 401. The code for those four lives in `gateway/auth.py` and `gateway/jwks.py` of the `anthropics/claude-tag-wif-gateway-sample` repository, while the subject check is handled as a separate step.